Before sending an email or writing to a Google Drive file or folder, Claude can find out whether the content would reach people outside the organization. Claude Desktop on 3P does the lookup with no prompt to the user: it reads the Google Drive sharing list of the item and may list as many as ten files of the user's own. The lookup is limited to Google Drive tools that Claude is already able to use without asking. This check of who can read a file or an email requires version 20.24353.0 or later and a Google Drive or Gmail server in `managedMcpServers`.